`inline-tools-2026-09-15` is the wider of the two betas for changing Claude's tools in the middle of a conversation. It allows changes by value and changes by reference, and it is listed for the Claude API, Claude Platform on AWS, Claude Models on Google Cloud (Anthropic managed) and Microsoft Foundry. Amazon Bedrock and Google's Vertex AI are not on that list. The other beta, `mid-conversation-tool-changes-2026-07-01`, handles changes by reference. Claude Sonnet 5 does not support mid-conversation tool changes.